**The `document_id` path parameter**

`document_id` is the only path parameter of the Claude API's Compliance API endpoint for getting project document content. It is a string that holds the document ID, written as a tagged ID such as `claude_proj_doc_abc123`. The path has no segment for a project ID, so this value is what identifies the document in the URL.

```
GET /v1/compliance/apps/projects/documents/{document_id}
```